Epic's medical event models, which are AI trained on real-world health records rather than general web text, were showing scaling laws at work, according to Seth Hain. The company's SVP of R&D said at Anthropic's "The Briefing: Enterprise Agents" that "we're seeing scaling laws apply to these models in the same way they apply to natural language models." Epic was building the models internally at the time.